`429` and `503` are the statuses on the Access Transparency transparency log endpoints (beta) that call for waiting. `429` means you are rate limited, and the client should honor `retry-after`. The limit is the Compliance API's own, applied to each parent organization and shared by these endpoints. `503` means the log is temporarily unavailable, so retry the request with backoff.